The Feature Factory was built by Michael Carpenter of Twilio, working as a product manager rather than a software engineer. He told Anthropic that the project ended up at more than 1,000 commits over 90 days, 425 MCP (Model Context Protocol) tools, a published npm package and a Claude Code plugin. Carpenter said it did not succeed because Claude Code wrote the code for him. He attributed the result to his deep knowledge of Twilio's platform, paired with Claude Code's ability to hold the entire codebase in context and reason across it.